A litigation timeline built without one of its expected document sources is incomplete, and the output should say so. To make the omission visible, any declared source that could not be accessed gets listed by name under Gaps in the finished chronology, and carrying on in silence is ruled out. That instruction is given to Claude by the `/chronology` skill, part of the litigation-legal plugin in Anthropic's anthropics/claude-for-legal repository on GitHub.